A developer at a furniture retailer sends the same long product catalog at the start of every Claude request and asks why she should pay full price to have identical text handled again each time. Prompt caching on Claude Platform addresses this. As Anthropic explains it, Claude first processes a prompt into an internal working state before it generates a response. That step is called prefill, and it is the expensive part of handling input. Prompt caching saves the resulting state, known as the key–value (KV) cache. When a later request starts with the same prefix, Claude reads the saved state back instead of recomputing it, and cache reads are billed at a fraction of the full input price. For her, the catalog belongs at the start of each request, unchanged, so that the prefix matches.